**Showing Claude's search query live in my UI**

I'm streaming Claude API responses and want a "Searching for…" line while web search runs. Is there a special channel for tools that Anthropic executes?

There's no special channel. Server tools, the ones the API runs for you, send their events through the ordinary server-sent events (SSE) stream. When Claude calls such a tool directly, its `server_tool_use` block follows the same pattern as a client `tool_use` block: one `content_block_start` event opens it, and `input_json_delta` events come after. The finished block looks like this:

```json
{
  "type": "server_tool_use",
  "id": "srvtoolu_01A2B3C4D5E6F7G8H9",
  "name": "web_search",
  "input": { "query": "latest quantum computing breakthroughs" }
}
```

The logic you use for client tool calls therefore applies here too. The `srvtoolu_` prefix on the `id` tells you the call is a server one.